A live sports-stats companion shows Claude's answers as they are generated. Its developer wants a small indicator whenever old tool output was trimmed from a request, but the handler only processes text and ignores the closing events of the stream.

With Claude API context editing (beta header `context-management-2025-06-27`), which clears old tool results or thinking blocks on the server, a streaming response reports the applied edits in the final `message_delta` event. The handler has to read that event and look at `context_management.applied_edits`:

```json
{
  "type": "message_delta",
  "delta": {
    "stop_reason": "end_turn",
    "stop_sequence": null
  },
  "usage": {
    "output_tokens": 1024
  },
  "context_management": {
    "applied_edits": [
      // ...
    ]
  }
}
```

Because the information comes in the last `message_delta`, alongside the stop reason and output token usage, the indicator can be updated as the reply finishes.